**Evening work that lands on the next day**

Leilani's team in Honolulu ran a long Claude session on a Monday evening. When she later checked the **Analytics** page in the Claude government organization admin portal, one tab placed the activity on Monday and another counted it under Tuesday.

The two tabs keep different clocks. **Overview** shows times in the browser's time zone, which for Leilani is Hawaii time. The **Breakdown** tab, a beta view of usage and estimated spend by member, product, or model, uses UTC days instead. Monday evening in Honolulu is already Tuesday in UTC.

When Leilani sets **First day** and **Last day** on **Breakdown**, she should read them as UTC dates. To capture a full local Monday, her range needs to include both Monday and Tuesday, which also brings in some hours from outside her local Monday.